A marketing technologist finds her Slack bot answering with an old prompt, or on an old model, and can't see why. She runs the Slack bridge for Claude Managed Agents from Anthropic's claude-quickstarts repository, which prints a line at startup showing where its agent ID came from: `Using agent ... (from ...)`.

If it reads `from CLAUDE_AGENT_ID`, there is no `claude-lock.json` entry, and the bridge is using an ID from `.env` or `.env.local`. Bun loads both files, and an older setup of this bridge wrote IDs there, so a leftover value can point at an outdated agent. She can fix it in either of two ways: run `ant apply agents environments` in the bridge directory, which writes the IDs to `claude-lock.json`, or delete the stale lines from those env files.